**Q: I noticed an `auto_raise` field on spend limits in the Claude organization API. Can an RBAC group limit or a seat-tier limit get one of those too?**

No. Only a Claude Enterprise member's per-user limit can have an automatic raise. On a `SpendLimit` object, `auto_raise` holds the automatic raise on that limit as a `SpendLimitAutoRaise` object, or `null` when the limit has none. A limit that is not an Enterprise member's per-user limit, such as one whose scope is `SpendLimitRBACGroupScope` or `SpendLimitSeatTierScope`, cannot carry a raise.

The field is read-only. It reports a raise that was set when the member's spend-limit increase request was approved automatically.